An intermittent failure puzzles the maintainer of an e-commerce team's chat-ops bot. The bot spots a new remote session (one that runs in the cloud), immediately requests its messages from Claude's Compliance API, and sometimes gets a 404. A manual retry later succeeds.

The failures line up with sessions that are `pending`. A remote session that is still being provisioned has no transcript yet, so its messages endpoint returns 404 until the session starts. This is one of the exceptions to the usual reading of a Compliance API 404, where a named resource was deleted or never existed and can be dropped.

The maintainer changes the bot to leave `pending` sessions on its list and request their messages once they have started. A 404 from a `pending` session's messages endpoint is no longer logged as a deleted session.